**`disableSkillShellExecution` in Claude Code**

`disableSkillShellExecution` is a setting introduced in Claude Code 2.1.91. It disables inline shell execution, and despite the word "Skill" in its name it reaches beyond skills. The setting covers three places in Anthropic's terminal coding tool: skills, custom slash commands and plugin commands.